**Picking a paused Claude Managed Agents session back up from a fresh process. Do I just answer every custom tool call it says is outstanding?**

Start from that list, then filter it. Find the latest `session.status_idle` event and read `stop_reason.event_ids`, which names the calls to answer. Skip a call in two cases: its thread has terminated, or it already shows a result that you didn't send. For a call that shows `ask`, check the session's events for your own earlier confirmation, since an approved call still shows `ask` and needs only its result.

The list can also be incomplete. With async tools, a call that is waiting for you might not appear in the latest idle event.